**Q: I'm a student in my first week at the clinic, and one of my intake summaries came back with my professor's name and the word QUEUED on it. What causes that in the claude-for-legal legal-clinic plugin?**

That comes from the supervision flag check, Step 6 of the `/legal-clinic:client-intake` skill. The step reads the supervision style and flag triggers in the clinic's configuration file, `~/.claude/plugins/config/claude-for-legal/legal-clinic/CLAUDE.md`. It tells Claude to note a flag when two conditions hold: the clinic has enabled a formal queue or configurable flags, and a trigger is present. Example triggers are a deadline being mentioned, a domestic violence indicator, or immigration status being at issue. The summary's Supervision flags section lists which flags fired and why. Under a formal queue, it is marked "QUEUED for [professor]."